Audit, Observability, and Compliance is one of the MCP Enterprise Interest Group's scope areas. It explores standardized audit trail formats for Model Context Protocol (MCP) tool invocations, integration with enterprise SIEM (security information and event management) and observability platforms, and evidence generation for the compliance frameworks SOC 2, HIPAA, GDPR and the EU AI Act. Sector-specific compliance patterns are included too, such as handling of protected health information (PHI) and data flows scoped by a business associate agreement (BAA) in healthcare environments.